**The token cost of advanced prompting**

Every example, extra prompt and detailed instruction uses up tokens. That added usage is called context overhead, and it is one of the challenges of applying advanced prompting methods. Because of this cost, a technique belongs in a prompt only where it makes sense and its use is justified. Anthropic raises the point in its discussion of working with long content in "Best practices for prompt engineering for 2026," dated November 10, 2025.